Thinking on Claude Mythos 5 is listed as "Adaptive (always on)". Adaptive means the model itself chooses how much to think, and the developer steers that choice with the effort parameter, whose default for this model on the Claude API is `high`. This differs from extended thinking, the manual mode based on `budget_tokens`, which belongs to earlier Claude models.